After a triage, more facts may be needed before a decision; access logs, prosecution history, market studies and survey evidence are examples. A running litigation clock calls for preserving evidence under a hold. The matter may also go to counsel for a formal opinion or to the IP OC (outside counsel) in the practice profile, and a posture of asserting rights triggers routing per `## Enforcement posture` in `~/.claude/plugins/config/claude-for-legal/ip-legal/CLAUDE.md`. These are the next steps in the memo template of Anthropic's infringement-triage skill, part of the ip-legal plugin.